Four times a year, an orchard cooperative on Claude Enterprise replaces the login details for its inventory service, and someone then has to update its Claude Tag Bundle to match. Oksana, the cooperative's only developer, wants her rotation script to cover that last step.

The Claude Tag API fits the job. On December 22, 2026, it gained endpoints that manage a Claude Tag Bundle's service credentials. Those endpoints arrived in beta, for Claude Enterprise organizations, and each request needs the `experimental-claude-tag-2026-10-21` beta header.

Oksana may not need a new key. An existing Enterprise Admin API key can change these credentials as long as it holds the `write:claude_tag` scope. Her steps are to confirm that her key has that scope, add the beta header to the script's requests, and keep in mind that the endpoints are beta.